**v2.1.246 and v2.1.257: the npm reinstall wait**

v2.1.246 and v2.1.257 mark two changes in how Claude Code handled an npm reinstall of its binary while starting the background service that hosts background sessions. Before v2.1.246, Claude Code failed at once, without waiting. Before v2.1.257, the wait stopped at ten seconds in every case, so the `EACCES` (permission denied) error appeared while another Claude Code process was still downloading an update.